A TypeScript invoice-processing agent uses the Anthropic SDK tool runner, which runs Claude's tool loop, with structured output and a task budget. Whenever the developer asks the runner to condense the history with `compactBeforeNextTurn()`, a 400 error comes back.

That method sends an on-demand compaction request (Claude API beta `compact-2026-09-04`), which returns a summary in place of a reply. Two settings are worth checking.

The first is output controls. The API rejects `stop_sequences`, `output_config.format`, and a `tool_choice` of type `any` or `tool` on a compaction request. The runner drops these for that call and restores them on later requests. If one of them still triggers the 400, she should upgrade to the latest version of the SDK.

The second is the task budget, which the runner passes along unchanged. A value in `output_config.task_budget.remaining` makes the compaction request fail with a 400, so she leaves that field unset.